# Worked example: reading a week of spend limit changes

An administrator pulls five entries for one workspace from the Compliance API feed at `GET /v1/compliance/activities`. They are shortened here and use placeholder IDs.

```json
[
  {"type": "workspace_member_spend_limit_created", "account_id": "account_id",
   "workspace_id": "workspace_id", "limit_action": null},
  {"type": "workspace_member_spend_limit_updated", "account_id": "account_id",
   "spend_limit_id": "spend_limit_id", "new_limit_usd": 7500},
  {"type": "workspace_spend_limit_updated",
   "previous_limit_usd": 100000, "limit_usd": 150000},
  {"type": "workspace_spend_limit_alert_emails_updated",
   "alert_emails": ["finance@example.com"], "workspace_id": "workspace_id"},
  {"type": "workspace_spend_limit_deleted", "request_source": "console",
   "tagged_spend_limit_id": "tagged_spend_limit_id"}
]
```

**Entry 1.** A Claude Code spend limit was created. `workspace_id` is the workspace's tagged ID. `limit_action` would state the action taken when the limit is reached, but it is optional and null here. The optional `limit_usd` is absent.

**Entry 2.** The amount of a per-member Claude Code limit was updated. `new_limit_usd` counts USD cents, so the new threshold is $75.00, not $7,500. The activity can also include `workspace_id`.

**Entry 3.** This type lacks "member" in its name and reports a changed amount on a workspace-level API spend limit. Both amounts are in USD cents, so the limit rose from $1,000.00 to $1,500.00.

**Entry 4.** The workspace's spend limit alert email recipients were updated. `alert_emails` is an optional array of strings, and `workspace_id` is optional too.

**Entry 5.** A workspace-level API spend limit was deleted, with `request_source` set to `"console"`. A deletion of this type may also carry `spend_limit_id` and `workspace_id`. It does not record the removal of a Claude Code limit, which would appear as `workspace_member_spend_limit_deleted`.